Protecting an organization's data sometimes costs detail in its analytics. For certain Claude Enterprise organizations, Anthropic leaves out parts of Claude Code and Cowork use, so the Claude Enterprise Analytics API may report code changes and skill use below the real level or at zero, and connector figures may also run low. The code-change and skill numbers are unsuitable as usage measures there. The organizations affected are those using customer-managed encryption keys, abbreviated CMEK.